# The StockPilot eval suite: twelve tasks tied to business outcomes

StockPilot is the inventory-management agent for an outdoor-gear retailer at the center of "Compose multi-agent systems with Skills and MCP," Workshop W5 of Code with Claude 2026. The materials sit in the `agent-decomposition/` folder of Anthropic's `anthropics/cwc-workshops` repository, which is marked as not maintained. Participants restructure the agent and check each change against evals, meaning graded test tasks. There are 12 of them, labeled R1 through R9 and F1 through F3, and each one is paired with a business outcome that is at stake.

The first five, R1 to R5, cover a lookup, a list, a purchase order (PO), lead times and an adjustment. Together they establish basic correctness on reads and writes. R6 asks for a reorder recommendation and R7 for a 14-day forecast, and both check that the agent orders the right amount in routine cases.

R8 is a forecast for a promotion month, and its question is "Do we under-stock the promo?" R9 produces the weekly report and is judged on whether leadership gets something usable.

The three F tasks are each framed as a business question. F1, the daily low-stock sweep, asks, "Does the top-seller stockout get caught — in time?" F2, a promo reorder that includes a forecast, asks, "Can the buyer trust the recommendation?" F3 sends low-stock alerts in a batch and asks, "What do 10 routine alerts cost us?" The F series therefore puts timeliness, trust and cost in front of the participant, in addition to the correctness checks that open the R series.